Claude Mythos Preview belongs to the Claude models that think on every request, so the off value `"disabled"` has no use with it. The Claude API answers a request that tries `"thinking": {"type": "disabled"}` on this model with a 400 `invalid_request_error`. What a developer can still adjust is effort, set in `output_config.effort`. The way to cut thinking down on Claude Mythos Preview is to send no `thinking` parameter at all and pick a lower effort level:

```json
{
  "output_config": {"effort": "low"}
}
```

Claude Mythos Preview still thinks with this setting, because it has no off state.